Every customer on the Claude API can call Claude Fable 5.2 without going through a verification program. Organizations that have been verified through one of Anthropic's verification programs, such as the Cyber Verification Program, have a second model available whose capabilities match those of Claude Fable 5.2. This verification-gated model is Claude Mythos 5.2, and its Claude API ID is `claude-mythos-5-2`.